**What does a custom tool definition look like in the Agent SDK workshop's Python code?**

In the Claude Agent SDK workshop, you put the `@tool` decorator on an async function and give the decorator three things: a name, a description and an input schema. The function takes a dict and returns a dict. Here is the workshop's mock knowledge base search:

```python
@tool(
    "search_knowledge_base",
    "Search the internal knowledge base for articles matching a query.",
    {"query": str},
)
async def search_knowledge_base(args: dict) -> dict:
    kb = _load("knowledge_base.json")  # static JSON
    query = args.get("query", "").lower()
    matches = [a for a in kb if query in a.get("title", "").lower()]
    return _text_result(f"Found {len(matches)} article(s): ...")
```

Inputs arrive inside `args` and are read with calls like `args.get("query", "")`. The result goes back through `_text_result(...)`, a helper in the workshop's code.